"Can each doctor just describe how bad a reaction was in their own words?" asks a principal investigator planning a multi-arm trial. She would also like to pick a ready-made scale herself this afternoon.

The NIH/FDA Phase 2 and 3 clinical trial protocol template in the clinical-trial-protocol skill, part of Anthropic's anthropics/healthcare repository, answers both points under 8.3.3.1 Severity of Event. All adverse events are assessed by the study clinician using a grading system that the protocol defines, and the protocol describes the method of grading an event for severity. She does not have to build a scale from nothing: the template notes that many toxicity tables are available and are adaptable to various study designs. The choice should not be hers alone, though. Selection of a toxicity table or severity scale should be made in consultation with the study Medical Monitor.